Routing a conversation to a different model midway, changing effort or thinking at the top level of the request, and rewriting `system` or `tools` all alter a setting while a Claude API conversation is under way. An application that does any of these has a conflict with message threads, the feature that avoids re-uploading history. The cause is that a thread keeps part of the request fixed, so compare such changes with the thread's field rules before combining them.